A property-management app sends Claude full-resolution photos of apartments along with long PDF utility statements and rent tables, and these files account for most of its Claude API input cost.

Photos and documents get different treatment. Downscale each image to what the task needs; if the eval shows a smaller photo is enough to spot a broken window, send the smaller one. For tables and PDFs, use the Files API together with code execution, so that extracting or computing, such as totalling the utility charges, is done by code in a sandbox.

The sandbox has to have a job to do. When a file offers nothing to extract or compute, code execution only adds tokens, and that part of the workload should skip it.